**Q: I haven't hooked up any legal research service. I assume Anthropic's claude-for-legal law-student plugin won't run until I do?**

It will run. The law-student plugin works with or without a research tool, but its README advises connecting one first because the citation guardrails depend on it. With no research tool connected, two things happen. Every citation is tagged `[verify]`, and the reviewer note above each deliverable records that sources weren't verified. Connecting a tool, such as the CourtListener or Descrybe legal research connector, lets the plugin do more of the verification for you.